**Sorry if this is obvious, but can I read what my lead agent actually told a helper agent to do, and what the helper answered? Using Claude Managed Agents.**

Yes. Both directions show up on the primary stream, `/v1/sessions/{session_id}/events/stream`, in Claude Managed Agents (beta). Your lead agent is the primary thread's agent, and the helpers are subagents, each working in its own session thread.

A task or follow-up going out to a subagent appears as `agent.thread_message_sent`. It names the recipient in `to_session_thread_id` and `to_agent_name`.

A report or question coming back appears as `agent.thread_message_received`. It names the sender in `from_session_thread_id` and `from_agent_name`.

The message itself is in `content` on both events. Use the `to_` fields for outgoing messages and the `from_` fields for incoming ones.